Dalia, a backend developer at a logistics company, has a Go service whose Bedrock agent setup keeps saved notes. She needs to add, read, change, list and remove individual notes, and she wants to know where those calls live before she writes her own HTTP wrapper.

The Anthropic Go SDK (anthropic-sdk-go) already covers this. The individual entries inside a Bedrock memory store are called memories, and the beta service `client.Beta.Bedrock.MemoryStores.Memories` manages them with five methods:

- `New` creates a memory in a store.
- `Get` retrieves one memory.
- `Update` changes a memory.
- `List` returns the memories of a store.
- `Delete` removes a memory.

The service is nested under `MemoryStores`, which handles the stores themselves, so Dalia uses `MemoryStores.New` for a store and `MemoryStores.Memories.New` for an entry in it. Both sit under `client.Beta`, which marks them as beta.